**On `ccr_agent_proxy_profile_bound`, which field says what channel the Claude Tag Bundle was attached to?**

Read `scope_id`. Both `ccr_agent_proxy_profile_bound` (a Bundle is attached) and `ccr_agent_proxy_profile_unbound` (a Bundle is detached) put the agent ID there. The agent ID is the Activity Feed's `cagt_`-prefixed identifier for a Slack channel or workspace.

The field name differs on the events about the channel or workspace itself: `ccr_agent_created`, `ccr_agent_updated`, and `ccr_agent_deleted` hold the same kind of ID in `agent_id`. To build one timeline for a channel, match `scope_id` on the attach and detach events against `agent_id` on the others. The Claude Tag API is in beta and available to Claude Enterprise organizations only.